Handling partial responses is one of the best practices for streaming from the Claude API. A stream delivers content incrementally, through `content_block_delta` events, and it can be interrupted before the message is complete. The application may then hold incomplete content, such as the first paragraphs of an answer without the rest. Code that consumes a stream needs to account for this case and should not assume that whatever text it has gathered is the entire reply.